**Host-level selectors in SPIRE**

Host-level selectors identify a workload in a SPIRE registration entry when it runs outside Kubernetes, for example a Claude API client on a virtual machine that authenticates through Workload Identity Federation. `unix:uid:1000` is a typical one. `unix:path` is available as well, with a precondition on the SPIRE Agent: the configuration of its unix workload attestor has to contain `discover_workload_path = true`. The entry maps whichever selectors are chosen to the workload's SPIFFE ID.